A game studio's accountant knows the company wallet holds a large quantity of a token worth a fraction of a cent. She searched the whole balance comparison and the token is nowhere, not even flagged as missing.

The tres-asset-balance-validation skill in the TRES Finance plugin for Claude Code, which validates TRES wallet balances against DeBank, applies a price filter. Tokens with `price < $0.01` are excluded from all of its reports. That covers zero-price tokens, tokens whose price is null, and micro-cap tokens.

The condition is on the token's price, so a token priced under one cent is left out of both the HTML and the PDF report. The price filter is among the topics listed in the report's Notes & Caveats.